**Q: We only put our collector's auth token in Claude Code's managed settings, no endpoint. Now developers say their own endpoint setting has stopped working. Is that a bug?**

It's intended behavior on Claude Code v2.1.217 or later. Setting a credential in managed settings, meaning `OTEL_EXPORTER_OTLP_HEADERS`, `OTEL_EXPORTER_OTLP_CLIENT_KEY`, or `OTEL_EXPORTER_OTLP_CLIENT_CERTIFICATE`, has two effects:

- Claude Code removes the developer-set per-signal versions of that same variable, for example `OTEL_EXPORTER_OTLP_LOGS_HEADERS` when you set the generic headers.
- Claude Code removes all developer-set endpoint variables, both the generic one and the per-signal ones.

The second step exists because your token would otherwise be sent to a collector that the managed settings never selected. Put the endpoint in managed settings alongside the credential. Sessions exporting to the Enterprise Admin Console's collector follow different rules.